**Which addition to `tools` puts a Messages API call outside HIPAA eligibility?**

A call to `/v1/messages` on Claude Platform is not HIPAA eligible when its `tools` include an entry of type `advisor_20260301`. That entry sets up a second, stronger model to read the conversation and hand the request's executor model a plan or course correction. The feature is the advisor tool, currently in beta, and "Not eligible" is its stated HIPAA status.